**I assumed the Anthropic Rust client sets up OpenTelemetry by default and picks a tracer provider for me. Why are there no spans for my Claude requests?**

Neither assumption holds. OpenTelemetry tracing in the Anthropic Rust SDK, which is in beta, is opt-in, and you turn it on with the `opentelemetry-0_33` Cargo feature:

```bash
cargo add anthropic --features opentelemetry-0_33
```

Registering the tracer provider, the OpenTelemetry component that receives the spans, is your application's job. Once the feature is on and your application has registered a provider, the SDK emits one span for each request to that provider. Check both pieces if spans are missing. The crate's docs.rs reference for `telemetry` shows the setup.